**My system prompt tells the agent to save notes as files in its mounted memory folder. We're moving to Amazon Bedrock next sprint, so will that instruction still make sense?**

You'll need to rewrite it. Claude Managed Agents on Amazon Bedrock (beta) doesn't mount a memory store as a directory. The agent reaches the store through the memory toolset, `memory_toolset_20261030`, which you add to the agent's tools.

Look at permissions while you're there. If the toolset's `default_config` has no permission policy, it gets `always_allow`, and the agent can both write and delete memories without your approval. To have a person approve memory calls, set `{"type": "always_ask"}` in the toolset's `default_config.permission_policy` and in each `configs` entry that names another policy.